**Our bootstrap server sends a Private Service Connect URL for Vertex AI, but Claude Desktop acts like it never got it. Why?**

The likely cause is origin pinning. In Claude Desktop on 3P, `inferenceVertexBaseUrl` ("Vertex AI base URL", a string, available since 1.2581.0) holds your Private Service Connect endpoint, if you use one. When a bootstrap server (a server that returns configuration to the app) delivers that URL, it must share the origin of `bootstrapUrl`, or the app drops it. Setting `bootstrapOidc` lifts the limit. It never applies to values from an MDM profile, the local configuration file or the Enterprise Admin Console.

The key is also consent-required: a bootstrap-delivered value waits for user approval unless machine-scoped device management set the server's address. `trustBootstrapDelivery` overrides that default.